Renée administers IT for an engineering contractor whose AWS workloads run in an AWS GovCloud (US) region. She planned to have Claude in Excel and PowerPoint call Amazon Bedrock there with nothing in between, and she is drafting the rollout schedule.

That plan needs to change. The Bedrock direct connection path of Claude's Office add-ins (Claude for M365), in which the add-in calls Amazon Bedrock itself, does not support AWS GovCloud (US) regions. An alternative is the LLM gateway path, where requests route through a gateway that her organization operates, such as LiteLLM, Portkey or Kong, and her team supplies the gateway URL and API token. One caution belongs in her schedule: Anthropic has not tested a gateway with Amazon Bedrock in GovCloud.